A cloud architect at an insurer finds Claude called from three clouds: a key file downloaded from Google, an access key ID and secret on AWS, and an exported certificate on Azure. He needs to know which can stay under the company's approved cyber access.

Anthropic's Cyber Verification Program rules out all three, for Red Team Access and, by December 15, 2026, for Defense Access:

- Google Vertex: downloaded service account JSON key files are not permitted.
- Azure AI Foundry: API keys and exported service principal client secrets or certificates are not permitted.
- Amazon Bedrock: IAM user access key pairs are not permitted.

Bedrock has one exception, short-term Bedrock API keys that expire within 12 hours or the length of the Bedrock session, whichever is shorter. Each platform's users and workloads must use short-lived credentials from that platform's native identity service.